Where does the question go when Claude is asked to cite a document? Anthropic's example requests for plain text and PDF place it in the same user turn as the document, after it. In this Python example, `file_id` is the `id` returned by a Files API upload:

```python
content = [
    {
        "type": "document",
        "source": {"type": "file", "file_id": file_id},
        "citations": {"enabled": True},
    },
    {"type": "text", "text": "Summarize this document."},
]

response = client.messages.create(
    model="claude-opus-5-6",
    max_tokens=1024,
    messages=[{"role": "user", "content": content}],
)
```

The two blocks, `document` and then `text`, are sent together through the Claude API's `client.messages.create`.